# Lab exercise: one Python call, run at three moments

This exercise uses the Python SDK to follow an Amazon S3 bucket registered as customer-owned storage for Enterprise Frontier Safeguards (EFS, in beta). The call is an Admin API request and takes the credentials used to set up customer-owned storage.

```python
client = anthropic.Anthropic()

storage = client.beta.organization.external_storage.retrieve(
    "estrg_01SDCCSbTxrXDpWc1phhtcfK"
)

print(f"status: {storage.status.type}")
```

**Moment 1: after registration.** The output is `status: pending_configuration`. *Does `status` include health fields?* No. The bucket isn't activated yet, and the Claude Console shows **Needs setup** until **Test setup** passes. The fields `healthy` (whether the latest check passed) and `last_checked_at` (when it ran) accompany only `available`, `active`, and `draining`.

**Moment 2: after Test setup passes, with no workspace using the bucket.** The output is `status: available`, shown in the Console as **Ready**. *What sets the health fields?* Activation sets them. They are set again when the bucket passes Anthropic's check before it's attached as `safeguards_storage`. On Claude Platform, a daily check that reaches a result also sets them.

**Moment 3: a workspace uses the bucket, and the latest check failed.** *What prints?* Still `status: active`. The Console's **Failed last check** label has no `status.type` value. It appears when an `available` or `active` bucket has `healthy` set to `false`.

**Follow-up question.** *If `healthy` is `true` at moment 3 instead, is the bucket working?* Not necessarily. A daily check that reaches no result leaves both fields unchanged, so `true` may describe an earlier check. Send requests and confirm that new objects arrive under `slab/` or `safeguards-data/slab/`.